# Search, enrich, create: comparing Apollo tools in the enrich-lead skill

The enrich-lead skill in the Apollo plugin for Claude Code and Cowork directs Claude to several Apollo MCP tools. One search tool recurs in three situations, while the tools for company data and contact creation each have a single job.

## One search tool, three uses

`mcp__claude_ai_Apollo_MCP__apollo_mixed_people_api_search` is used differently depending on the moment:

| Moment | Trigger | How the search is set up | What follows |
|---|---|---|---|
| Before enrichment | Ambiguous input, such as just "CEO of Figma" | Relevant title and domain filters | The person is identified, then enriched |
| After a failed match | `apollo_people_match`, the person-enrichment tool, does not match | Looser filters | The top 3 candidates are shown, the user picks one, and enrichment is repeated |
| After the contact card | The user chooses "Find colleagues" | `q_organization_domains_list` set to that company | A search for more people at the same company |

The first two uses aim to pin down one individual. The third widens the view to others who work at that individual's company.

## Tools with a single role

`mcp__claude_ai_Apollo_MCP__apollo_organizations_enrich` concerns the company and not the person. The skill has Claude call it after the person is enriched, supplying the company domain to pull firmographic context.

`mcp__claude_ai_Apollo_MCP__apollo_contacts_create` adds a record. It belongs to the "Save to Apollo" action, which creates the person as a contact with `run_dedupe: true`. The "Add to a sequence" action works another way: Claude is told to ask which sequence the user wants and then run the sequence-load flow.